The **Retention period for Claude Tag sessions** row sits in the **Data retention** section of **Organization settings > Data and privacy**, and it controls automatic deletion of inactive Claude Tag sessions in Slack on the Enterprise plan. To start, select **Days** in the row's unit menu and enter the days, from 30 to 36,500. To change the period, enter the new number of days. To stop, select **Off** in the unit menu. After any of these changes, click **Apply changes** and then **Confirm changes**.